**`previous_value` and `current_value` are both null in a `claude_user_settings_updated` entry. Can I recover them from the Compliance API Activity Feed?**

Possibly. Check the member's email domain first. When an account-level activity (one belonging to a member's account, with no organization) was recorded for someone on a domain your parent organization hasn't verified, the feed substitutes placeholders for some details:

- `ip_address` reads `0.0.0.0`
- `user_agent` reads `UNKNOWN`
- every `previous_value` and `current_value` in `claude_user_settings_updated` is `null`

Verifying that domain brings back most of these details, though not necessarily all. Before you do it, know that if the parent organization requires SSO, the newly verified domain will require SSO too, for the same products.